"We already pay for Claude every month, so why won't it connect?" writes a yoga studio that wants to cover its own AI costs in a class-description writer. The studio has a Claude subscription and has never had Claude API access.

The connect button uses Linked billing, a beta feature of Claude Platform OAuth, and a subscription alone doesn't qualify. A customer is eligible only when its Claude organization pays Anthropic directly for API usage, through prepaid credits or invoiced billing. An organization with only a Claude subscription and no Claude API access of its own can't link the app at all. Organizations billed through the AWS, Google Cloud, or Azure marketplace aren't eligible either. The developer can still serve the studio by sending its requests as ones that the developer pays for, leaving out `billing_policy` or setting `bill_to` to `self`.